**The orchestrator pattern in Claude Managed Agents: why reading dominates the bill**

Most agent workloads contain two unequal jobs: a little planning and judgment, and a great deal of mechanical reading and doing. Web research is the extreme case. Checking twenty facts against their authoritative sources pulls hundreds of thousands of tokens of web pages through a model, and when that model bills at frontier rates, the reading outweighs everything else on the invoice.

A Claude Cookbook notebook published on July 2, 2026 described the orchestrator pattern for Claude Managed Agents (beta `managed-agents-2026-04-01`) as an answer to this imbalance. The pattern assigns each job to a different model. A frontier model, the orchestrator, plans the research and writes the final synthesis, and it never touches a raw web page. Cheap models, the workers, do all the reading in parallel context windows and send back distilled findings.

Isolation keeps the expensive context small. Every worker instance takes one focused sub-question and researches it in a session thread of its own, so the large pages it fetches enter no other agent's context.

The notebook tested the pattern against the realistic alternative, a single frontier agent given the same tools, the same question and the same verification standard, and compared real bills and wall-clock time. On the authors' runs, the two arms read about the same amount of material. The difference lay in the rate: 84-98% of the team's input tokens were billed at the worker's price. Those runs were made before the notebook moved to the `multiagent_20261001` type of `multiagent` block, the configuration that lets an orchestrator delegate, so the range describes that earlier setup.